A developer is wiring her own agent loop to the desk_agent eval from the latency cookbook in Anthropic's claude-cookbooks repository, and she wants to know which part of the long policy manual applies when an adjuster needs a dollar figure with the customer still on the phone.

That part is Section 9, "Desk Settlement Procedure (Live Calls)", in the manual of Acme Insurance, a made-up insurer. It covers requests for a settlement figure on a first-party physical damage claim while the customer is on the line. The desk assistant works the steps in order and uses only facts in the claim file. Sections 1 to 6 supply the tables and definitions, and wherever they leave room for interpretation, Section 9 controls. When she finds an ambiguous line in an earlier table, Section 9's reading is the one to follow.